`examples[].results` and `variants[].metrics` both hold numbers in the hillclimb state schema (v2), the JSON behind the Claude API skill's eval report, but they have unequal standing. The first, a map from variant id to `RepResult[]` on each example, feeds every aggregate in the UI and is evaluated when the report renders. The second is a fallback: the renderer consults it only for a metric that is absent from the `scores` of every example.